How long must a replaced, removed, or turned-off key or bucket keep working in Google Cloud? For Enterprise Frontier Safeguards (EFS, in beta) on Google Cloud's Agent Platform, the answer comes from retrieving the project's data controls with the Claude API's beta data controls API. Once EFS no longer uses the item for new data, and not before, it shows up under `retired_keys` or `retired_buckets`. The customer keeps it until the time given in `expires_at`.